A 400 validation error on a Claude Managed Agents (beta) request can come from a name collision in `subagents.predefined_agents` or `workflows.predefined_agents`, the lists of existing agents available for delegation or workflow runs. Neither list accepts the advisor, the consulting model configured through its own `advisor` setting (absent on Amazon Bedrock). As long as that setting is enabled, neither list accepts an agent bearing the advisor's reserved name either. The reserved name is `anthropic.advisor`.